`ANTHROPIC_API_KEY` is the environment variable from which the Claude SDK and the CLI read a Developer API key, the secret created in the Claude Console and sent with each request. In Python, constructing the client with no arguments is enough once the variable is set. The `api_key` argument is the explicit alternative, suited to a key fetched from a secrets manager.

```python
client = Anthropic()  # reads ANTHROPIC_API_KEY
# Or pass a key that you load from a secrets manager:
# client = Anthropic(api_key=key_from_your_secrets_manager)
```